**There are two dates floating around in our Managed Agents notes, 2026-04-01 and 2026-10-21. Which one am I supposed to send?**

Both, in different headers. For raw HTTP calls to Claude Managed Agents, `2026-10-21` is the value of the version header, while `2026-04-01` is part of the beta name that goes in the beta header:

```bash
-H "anthropic-version: 2026-10-21"
-H "anthropic-beta: managed-agents-2026-04-01"
```

The beta value is the whole string `managed-agents-2026-04-01`, not only the date. These two headers travel together on Managed Agents requests, whether you are creating an environment at `/v1/environments`, an agent at `/v1/agents` or a session at `/v1/sessions`. They accompany the `x-api-key` header that carries your API key and `Content-Type: application/json` for the JSON body.